**Putting the bucket next to Anthropic's reads and writes**

An infrastructure engineer planning a Google Cloud Storage bucket for Enterprise Frontier Safeguards (in beta) may want it in the region that Anthropic accesses it from. Anthropic performs its reads and writes on such customer-owned buckets from one region, and a bucket located elsewhere can change what you pay for network transfer. The region that matches Anthropic's access, and the one Anthropic recommends, is `us-east5`.